Lena volunteers for a digital literacy group with members in Germany and Australia, and she is compiling a handout on whom to reach at Anthropic when a Claude user has a safety worry. Her draft lists only "try the website", which she knows is too vague.

Three articles in the Claude Help Center's "Privacy and legal" collection (support.claude.com) give her something specific to cite. "Online Safety Contacts" is the article on contacts for online safety. "Designated point of contact for users in the EU" applies to her members in Germany and to other users in the EU. "Report a Concern: Australian DIS Standard compliance" is for reporting a concern about compliance with the Australian DIS Standard. Lena can list each title on the handout beside the audience it serves, with the collection's address: https://support.claude.com/en/collections/4078534-privacy-and-legal.